**Every claim checks out, so what is left?**

After issuer, audience, subject and timestamps all pass inspection, a denied Workload Identity Federation exchange on Claude Platform may come down to the verification keys. With keys registered `inline`, ask whether the issuer has rotated its signing key since registration. With `explicit_url`, request the configured key set URL yourself. With `discovery`, retrieve the `/.well-known/openid-configuration` document over public HTTPS on port 443 and see whether its `jwks_uri` resolves. This final step is the JWKS reachability check.